**`ctrl+f` for killing background agents in Claude Code**

`ctrl+f` became the shortcut that kills all background agents in Claude Code 2.1.47, dated February 18, 2026. It took over from the earlier method, which was pressing ESC twice. The same release changed what ESC did: pressing it to cancel the main thread left background agents running. Version 2.1.49 (February 19, 2026) then listed the Ctrl+F keybinding for killing background agents with a two-press confirmation.